`attempt = 0`, placed right after `await messageStream.finalMessage()`, turns a retry limit into a limit on consecutive failures. In a retry loop around the streaming beta tool runner of the Claude TypeScript SDK, each completed turn clears the counter, so total failures over the conversation are not what the cap measures. Once the runner finishes with no error, `break` exits the outer loop.

```typescript
for (let attempt = 0; ; attempt++) {
  try {
    for await (const messageStream of runner) {
      const message = await messageStream.finalMessage();
      attempt = 0; // this turn completed
    }
    break; // the runner finished cleanly
  } catch (err) {
    if (err instanceof Anthropic.APIError || attempt >= 2) throw err;
    runner = client.beta.messages.toolRunner({ ...runner.params });
  }
}
```